Returning to a previous release can undo the cleanup after an agent identity key change or leak in self-hosted Claude Managed Agents. The cause is that the earlier release boots from the Compose directory or values files it had before, which may contain or point to an outdated key. If so, swap in the current key and its files before rolling back. An outdated list of published keys can also restore a leaked key, so copy the current settings into `published_key_files`.